Time passing is not what removes a record of an organization's standing on a security control in claude.ai. The record may hit its end date, it may end automatically, or the organization's custom retention period for conversations may elapse. After any of those three events, the value, dates and other fields are still stored, and so is the written comment. Security posture attestations instead stay until someone clears them or Anthropic deletes them along with the organization.